**The GitBook plugin for Claude: scope and contents**

GitBook is a plugin listed in the Claude Marketplace at claude.com/marketplace/plugins/gitbook. Its listing describes it as a comprehensive skill for GitBook documentation. The stated scope is to create, manage and author GitBook sites end-to-end, working through three routes: the GitBook MCP, the REST API and Git Sync. OpenAPI reference docs and integrations also fall within that scope.

The plugin has two kinds of parts. One is a connector named Gitbook, which connects to mcp.gitbook.com. The other is a set of seven skills, each covering one kind of documentation task: build-integration, configure-site, cr-create, cr-review, document-code-change, write-docs and write-openapi.

Two of these skills build something larger than a single page. The first, configure-site, creates and maintains GitBook documentation sites end-to-end. It designs a site's structure from source content, scaffolds a Git monorepo, sets up the remote on GitHub or GitLab, and drives the GitBook API over either REST or MCP.

The second, build-integration, is for building, developing and publishing GitBook integrations. An integration in this sense is an app that runs inside GitBook. Such apps can add custom blocks, react to events, connect external services via OAuth and extend the editor. The product of configure-site is therefore a documentation site, while the product of build-integration is an app that adds to what GitBook does.